**`timeout` on background hooks**

The `timeout` field of a Claude Code hook stops applying once an async hook, a command hook with `"async": true`, is running in the background. Claude Code doesn't enforce it from that point. The rule differs for a hook run with `asyncRewake`, the kind that wakes an idle session immediately when it exits with code 2: Claude Code still enforces `timeout` on such a hook.